# Reading status codes during an end-customer ZDR rollout

Two steps in offering zero data retention (ZDR) to your customers (end customers) on Claude can return errors, and a `400` means something different in each. Start by identifying which request failed.

## The access test

On the Claude API, Claude Platform on AWS, and Claude Models on Google Cloud (Anthropic managed), you test access by sending one request through the workspace for eligible end customers, to a model that your Platform Zero Data Retention terms cover. A `404`, or the `400` error about model-specific data retention requirements, is the response until access is on. Enabling 30-day retention in that workspace is the wrong fix. Contact your account team when the error persists or when the workspace has standard data retention.

## The user profile update

Marking an end customer as eligible is an update to their user profile through `POST /v1/user_profiles/{id}`, under the `platform-efs-attestation-2026-11-05` beta. A `400` here has four possible meanings. The request may have omitted the beta header. Its eligibility list ID, which starts with `elst_`, may be unpublished or retired. The organization may lack access to the eligibility list. The last possibility is that the request used `{"type": "policy"}` although the organization has to name a list version.

A `403` points to permissions. One cause is a credential below the required role, which is developer or higher. The other is an organization that can't mark end customers. In that case, confirm that the terms have been accepted and that the credential comes from the organization that serves your end customers.

A `503` on the update calls for a retry, because it means that Anthropic couldn't check your access.